An HTTP 500 returned to a caller of an MCP tunnel (research preview on Claude Platform) can come from cloudflared, the tunnel's outbound connector, lacking a local target. Give it one by adding both `network_mode: "service:mcp-proxy"` and `--url http://localhost:8080` to the cloudflared service. To confirm that this is the cause, check the cloudflared logs for the line `No ingress rules were defined`.